**Example MCP request carrying `progressToken`**

`progressToken` asks the server for progress updates, and in a Model Context Protocol (MCP, version 2026-07-28) request it appears like this:

```json
{
  "jsonrpc": "2.0",
  "id": 1,
  "method": "some_method",
  "params": {
    "_meta": {
      "progressToken": "abc123"
    }
  }
}
```

The example is shortened. It omits the `_meta` request metadata `io.modelcontextprotocol/protocolVersion`, `io.modelcontextprotocol/clientInfo` and `io.modelcontextprotocol/clientCapabilities`. Every request MUST include the required `_meta` fields, so the token alone does not make a complete `_meta` object.